**Three moments when an advisor setup is checked**

An agent in Claude Managed Agents (beta, header `managed-agents-2026-04-01`) can be paired with an advisor, a second model that the primary thread consults mid-turn. Amazon Bedrock does not offer advisor models. The platform validates the pairing more than once, and the result of a bad pairing depends on the moment.

**The rule.** The advisor has to reach a minimum capability level. The agent's model may match its advisor in capability but may not exceed it. The advisor tool's model compatibility table is the authority on which pairs qualify.

**Moment one: saving the agent.** An invalid pair is rejected with a 400 validation error. A separate naming rule produces the same status. An enabled `advisor` reserves `anthropic.advisor`, so a request that puts an agent with exactly that name in `subagents.predefined_agents` or `workflows.predefined_agents` is refused. The advisor itself cannot be listed in either place.

**Moment two: creating a session.** The pair is validated again, and an invalid one again yields a 400 validation error. Session-creation code should therefore handle this error even for an agent that was saved successfully.

**Moment three: starting a consultation.** A check precedes each consultation. Here a pair that is no longer valid costs only that consultation, and the session continues.

The third outcome fits a wider guarantee: a consultation that fails or is interrupted never fails the agent's turn. The agent receives a generic notice that the consultation failed and keeps going.

Interrupts come in two scopes. Sent at the session level during a consultation, `user.interrupt` terminates the advisor thread, and no advice is delivered. Sent with the advisor thread's `session_thread_id`, it abandons that consultation alone.